**Q: Someone told me Claude Opus 4 and Opus 4.1 are gone everywhere. We have an old pipeline built on them. True?**

Both are retired, but each has exceptions. Claude Opus 4.1 is retired except on Claude Models on Google Cloud (Google managed) and on Amazon Bedrock. Claude Opus 4 has a single exception, Claude Models on Google Cloud (Google managed), so Bedrock isn't a fallback for it.

The two models have identical specs: a 200K-token context window, 32K max output, and a price of $15 per million input tokens and $75 per million output tokens. For comparison, the latest Opus model, Claude Opus 5.6, costs $4 and $20 with a 1M-token context window and 128K max output.